Three weeks into a new job, a marketing assistant is asked to find last spring's campaign plan somewhere among her team's many project areas, and then to set up a fresh area for the autumn launch. Her team works in Smartsheet, and the Smartsheet connector for Claude has tools for both jobs. For locating things it provides `search`. For moving through the structure it provides `list_workspaces`, which lists workspaces, `browse_workspace`, which looks inside one, and `browse_folder`, which does the same for a folder. A fifth tool, `create_workspace`, makes a new workspace. She can ask Claude in conversation to look for the spring plan and afterwards to create a workspace for autumn.